When the brand-voice-enforcement skill of Tribe AI's Brand Voice plugin for Claude Cowork cannot find any brand guidelines, it has Claude tell the user so and lay out three options. The user can run `/brand-voice:discover-brand` to find brand materials across their platforms, run `/brand-voice:generate-guidelines` to create guidelines from documents or transcripts, or paste guidelines into the chat or point Claude to a file. Claude is instructed to wait until the user provides guidelines before it proceeds.